**Why a customer's access token can stop working before it expires**

An unexpired access token that suddenly fails may have been revoked with the rest of its connection's tokens. Suppose a customer approves a second request for the same user profile with different scopes. Once the app exchanges that code, the new connection replaces the earlier one, whose tokens are revoked. Archiving the tokens' workspace has the same effect, as does unlinking from either side or sending one of the tokens to the revocation endpoint. These rules apply to `billing:attribution` connections in the Claude Platform OAuth beta.